**`allowed_callers` is an array. Will the Claude API complain if I put two entries in it?**

It accepts two. `"allowed_callers": ["direct", "code_execution_20260120"]` is a valid value, and it means Claude may call the tool either directly or from code running in the code execution container. The second route is programmatic tool calling, which needs the code execution tool at `code_execution_20260120` or later and a supported model such as `claude-opus-5-6`.

Valid isn't the same as recommended, though. The advised practice is one caller per tool: `["direct"]` or `["code_execution_20260120"]`. A single entry gives Claude clearer guidance on how best to use the tool. The choice is made tool by tool, so each definition in your `tools` list gets its own single value.